Monday's totals look poor and Tuesday's look unusually strong, yet the night supervisor at a bottling plant knows her crew ran normally. One possible cause is how the overnight shift was dated. The `time-config.md` file in the Claude for Manufacturing plugin says a shift that crosses midnight can belong either to the day it started or to the day it ended. No universal convention exists, and both are in use. Getting it wrong moves a whole shift of output to the wrong day, which makes the day look bad and the next day look good. The `onboarding` skill's time interview therefore asks each site directly which day such a shift belongs to.